**Keeping a live Claude moderation system getting better**

Refining moderation prompts, keywords and assessment criteria is an iterative job that continues after a Claude API moderation system reaches production. Each round of changes should draw on data from regular performance assessments. Suitable measures include precision (how much flagged content really violates policy) and recall (how much violating content is caught), though other metrics can be used too. Anthropic lists this cycle of measuring and refining as the production best practice "Continuously evaluate and improve."